When building a request that lists a group's members through the Claude API, two headers belong to the endpoint's definition: a string that is not marked optional and a string that is. For List Compliance Group Members (`GET /v1/compliance/groups/{group_id}/members`), the first is `anthropic-version`, sent for example with the value `2026-10-21`. The second, the optional one, is `x-api-key`.